Marco manages the firm's market-data subscriptions. Before an automated pitch-deck agent is connected to his feeds, he wants to know which parts of it touch the data and whether they could change anything there.

Two leaf workers in the Pitch Agent managed-agent template (anthropics/financial-services on GitHub) connect to data: `researcher` and `modeler`. Both reach the CapIQ and Daloopa connectors, and for both the access is read-only. Their tools differ. The `researcher` worker has `Read` and `Grep`. The `modeler` worker has `Read` and `Bash`, and its `Bash` is sandboxed. Neither of them holds `Write`, which the template gives to exactly one worker, `deck-writer`. Marco can therefore record two read-only consumers of CapIQ and Daloopa.